`parallel-cli-setup` is a skill in the Parallel plugin for Claude that prepares the Parallel CLI, the command-line tool, for use. It handles three tasks: installing or upgrading the CLI, authenticating, and checking the account balance. The plugin it belongs to offers web search, web research and web scraping for public pages.